**Instead of polling, can I get webhook events when an external key or external storage fails? Using the Anthropic Java SDK.**

Yes, there are events for both, added in different versions of the Anthropic Java SDK. Version 3.10.0 (2026-11-17) added webhook events for external key failure and recovery. Version 3.13.0 (2026-11-23) added webhook events for external storage failure and recovery. In each case the events cover the return to a working state as well as the failure.

A third event from the same period concerns user profiles. Version 3.7.0 (2026-11-09) added `user_profile.program_status_updated` and made it accepted on organization webhook endpoints. Version 3.13.0 or later includes all three additions.